Before sending a Claude API request with the beta advisor tool, two checks on the advisor model are worth making. First, is it a valid partner for the executor, the top-level model that writes most of the output? It has to be at least as capable; `claude-opus-5-5` as executor does not accept `claude-opus-4-8` as advisor, for instance. Second, does it require data retention, as Claude Opus 5.6 does, and does the organization meet that requirement? Failing either check produces the same response, `400 invalid_request_error`.